"Missing required header," replies the gateway that sits between a podcast-editing startup's laptops and the Claude API. The developer, who works with the `ant` CLI, needs to add the header and then confirm that it really goes out.

A proxy or gateway that requires its own header is a typical use for the `ANTHROPIC_CUSTOM_HEADERS` environment variable, which needs the latest version of `ant`. Each header is a `Name: value` line. The `--debug` flag then shows what the command sends, because it prints the HTTP request and response, with headers and body, to stderr:

```bash
ANTHROPIC_CUSTOM_HEADERS="X-Team: docs" ant --debug models list
```

One platform is an exception. On Claude Models on Google Cloud (Anthropic managed), the CLI ignores `ANTHROPIC_CUSTOM_HEADERS`, so custom headers aren't available there.